**Printing a reply as it arrives**

Noor's command-line writing helper, built in Python, sits silent until Claude's whole answer is ready. To make it feel livelier, she faked a typing effect that prints the finished text slowly, which only adds more waiting.

Streaming in the Claude API delivers text incrementally, so no imitation is needed. With the `anthropic` Python library, the Claude Cookbook's Retrieval Augmented Generation guide (July 2, 2024) gives two steps. First, call the `client.messages.stream()` method. Second, iterate over the `stream.text_stream` attribute:

```python
# stream comes from client.messages.stream()
for text in stream.text_stream:
    print(text, end="")
```

Each pass through the loop yields a piece of Claude's text response. Noor can delete her typing effect, send the request through `client.messages.stream()`, and print the pieces from `stream.text_stream` as they come in.